Tracy AI Interviewer, Qode's plugin in the Claude marketplace for one-to-one AI video and audio interviews, lists 14 tools. In alphabetical order, they are:

```
create_interview
create_top_up_link
get_balance
get_interview
get_open_link
get_results
invite_participants
list_interviews
list_participants
list_templates
set_host_name
set_open_link
suggest_interview
update_interview
```

Four of the names begin with `get_`, three begin with `list_`, and two each begin with `create_` and `set_`. The remaining three are `invite_participants`, `suggest_interview` and `update_interview`.